**The end customer's grant to the platform's AWS role in EFS**

The end customer's grant is the access that lets a platform save a customer-held bucket on that customer's Amazon Bedrock project for Enterprise Frontier Safeguards (EFS). It goes to the platform's AWS role and has two parts:

* On the KMS key: `kms:GenerateDataKey` and `kms:Decrypt`
* In the S3 bucket: `s3:GetObject` and `s3:PutObject`, only on `amazon-bedrock-retention-storage-validation/*`

The grant is needed when the end customer, and not the platform, holds the bucket and key.